Imagine that `Status: open` sits on lines 3 and 8 of `/memories/tickets.txt` and Claude asks to replace it. The application behind the Claude API memory tool should change neither line and is advised to answer:

```text
No replacement was performed. Multiple occurrences of old_str `Status: open` in lines: 3, 8. Please ensure it is unique
```

Had the text been absent, the file would also stay untouched, with this recommended reply:

```text
No replacement was performed, old_str `Status: open` did not appear verbatim in /memories/tickets.txt.
```

A single verbatim occurrence of the search text, `old_str`, is the condition for `str_replace` to edit anything.